CSS media queries are rules that override properties once the viewport reaches a given width, called a breakpoint. Anthropic's article "Build responsive web layouts" (October 10, 2025) says developers who write them by hand typically begin with base styles and then add breakpoints at common device widths: 768px for tablets, 1024px for desktop and maybe 1440px for large screens. Each breakpoint adjusts layout, typography and spacing, as in this example from the article:

```css
.container {
  width: 100%;
  padding: 1rem;
}

@media (min-width: 768px) {
  .container {
    padding: 2rem;
  }
}
```